**Two memory stores, two levels of file access**

Take a self-hosted Claude Managed Agents (beta) session with two memory stores, each copied locally under `/mnt/memory/<store>/`, and one of them attached with `access: "read_only"`. The file tools reach both directories, yet `write` and `edit` refuse paths in the read-only one. `bash` is subject to neither rule. Both directories were put in `allowed_roots` (TypeScript: `allowedRoots`; Go: `AllowedRoots`) and the read-only one also in `read_only_roots` (TypeScript: `readOnlyRoots`; Go: `ReadOnlyRoots`). The component that made those entries is the SDK's `EnvironmentWorker`.